A TypeScript developer building a wilderness first-aid guide added a backup model with the shortest config possible, just the model name. Ordinary questions work. Declined ones end in a 400 error where a second answer was expected.

The guide sends fast mode requests (`speed: "fast"`) and uses client-side fallback, in which Claude SDK middleware retries a refused request on another model. An entry that leaves `speed` out retries at `"fast"`, and a model with no fast mode answers that retry with a 400 error.

Setting the entry's `speed` to `null` removes `speed` from the retry, so it runs at standard speed. In TypeScript:

```typescript
{ model, speed: null }
```

The Python equivalent uses `None`:

```python
{"model": model, "speed": None}
```

For client-side fallback, use `null` on each entry rather than `"standard"`.